**Q: Doesn't the Common Room signals guide treat a post, a reply and a new forum thread as basically the same thing?**

No. All three are community signals, the 2nd-party category in the guide used by the Common Room plugin's account-research skill, but each has its own interpretation. A new community post shows someone who is actively engaged and has a question or an idea. A reply or reaction to a post is read simply as community participation. Starting a forum thread indicates that the person is seeking help or sharing feedback, and for this signal the guide adds that you "can engage directly". Of the three entries, the forum thread is the one that comes with that note about direct engagement.